**Q: Past the toy examples, is there a Claude Agent SDK cookbook recipe that shows an agent for a business leader, with production in mind?**

Recipe 01, "The Chief of Staff Agent", fits that description. Part of the Claude Agent SDK recipes in Anthropic's claude-cookbooks repository, it builds an AI Chief of Staff for a startup CEO in order to showcase advanced SDK features for production environments. The notebook demonstrates how to create agent architectures with governance, compliance and specialized expertise. It follows recipe 00, "The One-Liner Research Agent", in the foundations sequence, where each recipe builds on the one before. The notebook file is `01_The_chief_of_staff_agent.ipynb`, and its companion code is in `chief_of_staff_agent/`.